**Zoom Cobrowse: one token shared by the customer and the agent, or two?**

Use different tokens. Zoom Cobrowse has a customer role and an agent role, and the JWT authentication guide in the Zoom plugin's cobrowse-sdk skill (part of Anthropic's knowledge-work-plugins repository on GitHub) says to generate different tokens for each role. A JWT, or JSON Web Token, made for the customer is therefore separate from the one made for the agent. The guide's other rules apply to both: create them on your server with the SDK key and SDK secret, keep the secret out of client-side code, and make the tokens short-lived.